# Version boundaries for four Claude Code commands

The set of slash commands in Claude Code changes between releases. Some commands have a minimum version, and at least one was taken out. The table collects four cases.

| Command | Version condition | Purpose |
|---|---|---|
| `/pr-comments [PR]` | Removed in v2.1.91 | Displayed comments from a GitHub pull request |
| `/output-style [style]` | v2.1.269 or later | Lists output styles or switches to one |
| `/plugin-authoring` | v2.1.287 or later | Loads the reference Claude uses to write a mod |
| `/notifications` | v2.1.348 or later, gradual rollout | Lists the session's notifications |

`/pr-comments` is the removed one. Before v2.1.91 it fetched a GitHub pull request's comments, detecting the PR from the current branch or taking a PR URL or number, and it depended on the `gh` CLI. From v2.1.91 on, you ask Claude directly to view the pull request comments.

`/output-style` takes an optional style name, as in `/output-style concise`.

`/plugin-authoring` is a skill supplied by a built-in plugin, and that plugin can be switched off in `/plugin`, the plugin management command. Typing it is not always necessary, because Claude can load the same reference by itself when you ask for a mod.

`/notifications` shows items for the current session, such as a login that is about to expire or an MCP server waiting for you to sign in. Meeting the version minimum is not a guarantee here. The command is rolling out gradually, so type `/` and check whether the menu includes it.